In-house counsel who need a thorough read on one lawsuit or dispute ahead of a GC update or an outside counsel call can get it from a skill in Anthropic's claude-for-legal repository on GitHub. The output sets out where the matter stands now, recent changes, the upcoming deadline and unresolved questions, and it adds a check on whether the risk assessment should be revisited. That skill is `matter-briefing`, part of the litigation-legal (Litigation Counsel) plugin.